**Keeping assumptions out of customer personas**

A persona is meant to describe a real type of customer, and that requires evidence of how customers behave. When Claude is doing the analysis, supply records of the way people explain their problems, the questions they put to support most often, and the times when requests for help peak. What customers say about competing solutions belongs in the set too, along with which product features come up in their feedback and which never do. Together these make up the behavioral data that Claude needs for persona building.